**Q: Hi! Our server needs to prove its identity when users sign in with Claude. What are my choices, and where do I configure them?**

An app with a server is a confidential client, and it uses one of two methods. Both are set up on the app's **Client authentication** tab in the Claude Console.

* **Client secret:** a value that you create in the Console and keep on your back end.
* **Client assertion (`private_key_jwt`):** a short-lived signed JWT that an identity provider, such as AWS, Google Cloud, or Kubernetes, issues to your back end. Sending it proves that a request to `auth.claude.com` comes from your app.

Public clients skip this setup because they send no credential. Signing in with Claude is a Beta Service, so parameters can change.